A hardware store owner likes the idea of help with reordering but worries that an order will reach his fastener supplier before he has looked at it. Under the inventory-planner skill in Anthropic's small-business plugin, Claude drafts purchase orders and vendor emails and then waits for an explicit yes before either is sent.

The skill gives a reason for each. A purchase order (PO) commits money, and a vendor email goes out under the owner's name. Its list of prohibitions repeats the rule: "Do not send a PO or a vendor email without approval. Both spend money or spend goodwill."

Before asking for approval, Claude is told to state three things: the vendor, the line items and the total. The owner therefore sees who would receive the order, what is on it and what it costs before he answers.